**Claude Desktop v1.40609.1**

Claude Desktop v1.40609.1 was released on 2026-08-30. Its one user-facing change was an update of the bundled Claude Code CLI, the command-line build of Claude Code that ships inside the desktop app, to version 2.1.255. The release reported no user-facing changes for Code, for Cowork or for third-party (3P) deployments.